Lars covers a shipbuilder whose earnings rise and fall with the economy. Assuming steady growth forever after his last forecast year feels wrong for such a business.

The valuation reference of the initiating-coverage skill in Anthropic's financial-services repository gives a second way to set terminal value, the value beyond the forecast period in a Discounted Cash Flow (DCF) model. It is the exit multiple method:

```
Terminal Value = EBITDA(final year) × Exit Multiple
```

The exit multiple is based on current trading comps, meaning how similar companies are valued in public markets. The reference says this method is more appropriate for cyclical businesses, while its perpetuity growth method is for companies with stable, mature growth. Having chosen the exit multiple method, Lars should also run a terminal multiple sensitivity, which the reference calls for in that case.